A Skill that adds a library for the whole machine risks interfering with the computer of the person who runs it. Keeping installs local avoids that, so an author whose script needs an extra dependency should have the Skill install it locally and skip the global option. This guidance belongs to the runtime constraints for Agent Skills in Claude Code, the surface on which installing packages globally is discouraged. Agent Skills are Claude's reusable bundles of instructions, metadata and resources.